The `.rateLimited` case of Apple's `LanguageModelError` stands for two Claude API responses in Claude for Foundation Models, a Swift package in beta for the OS 27 releases. One is the rate limit error, HTTP 429. The other is the overloaded error, HTTP 529. Code that catches `.rateLimited` therefore handles both statuses. Common reactions are to answer that turn with `SystemLanguageModel`, to put the request in a queue, or to offer the user a retry control.